# Retrying after a failed automatic resume starts the call over

An automatic resume is a message thread (beta) continuing an early-stopped turn by itself in the Anthropic Go SDK. If one fails, or you leave its stream, trying again restarts the call from the beginning: output is billed again and tools can run again. The thread keeps the call's container, plus `System` and `Tools` if that call created the thread. Pass the call's other params and request options again.